A safety classifier can run on an organization's Claude API traffic without an access event being logged for that run. Automated processing of this kind is part of Anthropic's normal operation, and it continues when Access Transparency, the audit record of human access by Anthropic personnel, is enabled. The trigger for an access record is a person: if a reviewer at Anthropic later looks at the covered content, the Compliance API Activity Feed receives an activity of type `anthropic_access`.